Matching version numbers share a tentative retirement date across the Claude Fable and Claude Mythos models on Anthropic-operated platforms. The earliest, not sooner than June 9, 2027, belongs to `claude-mythos-5` and `claude-fable-5`. Next is not sooner than September 1, 2027, for `claude-mythos-5-1` and `claude-fable-5-1`. The latest, not sooner than November 9, 2027, covers `claude-mythos-5-2` and `claude-fable-5-2`. All six are fully supported and recommended for use, which is the Active state.